A choir director has a ten-page PDF of sheet music. The first five pages hold one piece and the last five hold another, and she wants each as its own file for her singers. The pdf skill from Anthropic's anthropics/skills repository, which gives Claude instructions for working with PDFs, shows how the command-line tool qpdf splits out a page range:

```bash
qpdf input.pdf --pages . 1-5 -- pages1-5.pdf
qpdf input.pdf --pages . 6-10 -- pages6-10.pdf
```

The first line writes pages 1-5 of `input.pdf` to a new file, `pages1-5.pdf`. The second writes pages 6-10 to `pages6-10.pdf`. The range is typed after `--pages .` and the output name after `--`. This suits her because each command produces one file with a chosen run of pages, and the skill's pypdf split example writes one page per file.